Between one `verify-sandbox` proof and the next, the last word on a sandbox's policy in the openshell-policy reference for Claude Managed Agents belongs to whoever holds one particular credential. It permits approving rules, creating sandboxes and reading their logs. The design gives it to the reviewer service, the audit collector and, via the `openshell` CLI, the dispatcher, while keeping it out of every workload container in which an agent runs. The file sits under `state/openshell/pki` with owner-only read access, put there by `make pki`, and it is the gateway client certificate.